**I have an organization's UUID and want to see who belongs to it right now. Does the Claude Compliance API have a call for that?**

Yes. The Claude API's Compliance API includes an endpoint called "List organization users", which lists the current user members of an organization. It is a `GET` request, and you identify the organization by placing its UUID in the `org_uuid` path parameter:

```
GET /v1/compliance/organizations/{org_uuid}/users
```

Replace `{org_uuid}` with the UUID of the organization you want to inspect. Note the word "current" in the endpoint's description: what it lists is the organization's current user membership.